Tomás maintains an open-source mapping library and has decided that his GitHub workflow should run Claude Code without a stored key. He wants to see a complete job laid out before he writes his own.

The README of the Claude Code Base Action gives an example for Workload Identity Federation, the method in which the workflow's GitHub OIDC token is exchanged for a short-lived access token. It grants the job two permissions, `contents: read` and `id-token: write`, and passes three federation inputs next to `prompt`:

```yaml
permissions:
  contents: read
  id-token: write

steps:
  - name: Run Claude Code with workload identity federation
    uses: anthropics/claude-code-base-action@beta
    with:
      prompt: "Your prompt here"
      anthropic_federation_rule_id: fdrl_xxxxxxxxxxxx
      anthropic_organization_id: 00000000-0000-0000-0000-000000000000
      anthropic_service_account_id: svac_xxxxxxxxxxxx
```

The rule ID, organization ID and service account ID shown are placeholders, so Tomás replaces them with his own values.